Two old model names sit in a genealogy site's letter-summarizing service on the Claude API. Requests to one still return summaries. Requests to the other come back from the Messages API as a 404 `not_found_error`. The developer filed both under "old" and wants to know why they behave differently.

Anthropic's model lifecycle has a separate state for each case, and the dividing line is whether requests succeed. A **Deprecated** Claude model is still functional, but it is no longer recommended and is likely to be less reliable than an Active, fully supported model. A **Retired** model is no longer available, so requests to it fail, and that 404 is how the Messages API on the Claude API reports the failure.

The path that calls a Retired model needs an active model now. A Deprecated model needs migrating before its retirement date.